Two header names sit side by side in the request form of an HTTP client, and the developer of a veterinary appointment-reminder service isn't sure which one to fill in. He holds an access token from `ant auth login`, the login command of the `ant` CLI, and his saved Claude API request template has a slot for `x-api-key`.

The type of credential decides the header. On the Claude API, `x-api-key` is only for API keys. An access token from `ant auth login` is sent as a bearer token, meaning the word `Bearer` followed by the token, in the `Authorization` header. He removes the `x-api-key` slot and adds `Authorization: Bearer <token>`.

In a `curl` command, the shell can fill the token in, so the header option looks like this:

```bash
-H "Authorization: Bearer $(ant auth print-credentials --access-token)"
```